`ask`, one of the tools in the Rootly plugin for Claude, accepts questions written in natural language. The questions can be about incidents, on-call, services and reliability data. It translates each question into Rootly API calls and returns structured answers. The Rootly plugin is listed in the Claude plugin marketplace for full-lifecycle incident management from the IDE.